**We keep our Appium scripts on our own machines. I assumed a Kobiton plugin for Claude would only run suites stored on Kobiton's side. Is that so?**

That assumption is mistaken. The Testing plugin in the Claude marketplace includes a skill, `run-automation-suite`, whose purpose is to run local Appium test scripts against devices on the Kobiton mobile testing platform. The scripts execute locally while the target devices are Kobiton's.

The skill guides the user through four stages: uploading the app, selecting a device, parsing capabilities, and executing locally. Its description says to use it when the user asks for things such as running mobile tests or validating an APK, so a request like "validate this APK on a Kobiton device" is the kind it is meant for.